The Claude Science product guide is an Anthropic document about Claude Science, its beta application for life science. It opens by covering which Claude surface to reach for and when. After that it goes deep on deploying Claude Science inside a research organization, and that part includes customer examples, a rollout roadmap, and answers to the questions that CIOs and IT leaders ask.